**Am I right that Anthropic's Customer Support plugin covers the follow-through too, like chasing an escalation or keeping help articles current?**

You are right on both counts, and two different skills handle them.

The `escalation` skill covers escalation tiers, a structured escalation format, impact assessment and follow-up cadence, so the rhythm of checking back is part of it.

The `knowledge-management` skill covers article structure standards, writing for searchability, review cadence and maintenance, which takes in the upkeep of knowledge base articles as well as how they are first written. Both are among the five skills in the plugin, published in Anthropic's knowledge-work-plugins repository.